**I usually tighten every default I find. Any downside to limiting Claude's Slack search to the channels it has joined?**

There is one. If you set Claude Tag's **Channels Claude can search** setting to **Only channels Claude is in**, Claude can no longer find messages in your other public Slack channels. Its answers can then miss context that your team expects it to have, such as a decision discussed in a public channel Claude was never added to.

Most organizations can leave the setting on the default, **All public channels**, where workspace search covers public channels across the workspace. That default doesn't bring private channels into search. If you do narrow it, an Owner of your Claude organization must make the change.